To stop a lab-notebook assistant from losing its cached context while scientists are at the bench, a developer proposes a timer that fires tiny `max_tokens: 1` requests during idle stretches. The product runs on Claude Sonnet 5 and Claude Opus 5.

These are keep-alive requests, which refresh the 5-minute prompt cache. On these two models, the setting to use is the 1-hour cache duration instead. Anthropic compared the two on August 23, 2026. On Claude Sonnet 5, keep-alives cost 7.7% less than the 1-hour setting with 5% of turns paused and about the same with 10%. On Claude Opus 5, no difference was measurable at either share. On both models, keep-alives cost more when a pause of 6 minutes or more came before every turn.

The developer can drop the timer and choose the 1-hour duration. This advice is specific to Claude Sonnet 5 and Claude Opus 5.